**Q: I'm new to this and trying to work out what Redacta counts as a patient identifier. Which fields does it pick up?**

Redacta, a pseudonymisation plugin on the Claude marketplace, names these patient identifiers and personal data among those it replaces with labelled tokens: NHS numbers, names, dates of birth, MRNs (medical record numbers), emails, phone numbers and postcodes. For NHS numbers, its listing specifies "Modulus-11 validation", a check that the plugin applies to that identifier type. The listing attaches this validation to NHS numbers only. Alongside these, Redacta also handles general personally identifiable information such as URLs, IP addresses, payment cards and account numbers.